An OAuth-based connection is one of the connection types (authenticated links to external services) in @Claude's configuration, as described by the `config-guide` skill of the claude-tag-troubleshoot plugin. It walks the admin through the provider's consent flow. The token that results is then stored as a credential on the chosen identity profile, which is the profile the admin selected to carry the integration. Google Workspace is the example the skill gives.